Code for the Claude Compliance API should generally branch on the HTTP status and `error.type`, but the endpoints for local sessions (sessions on users' machines) need an extra step. A missing session and an endpoint outage for the parent organization both arrive as a 404 `not_found_error`. Read the message to decide which one occurred:

```text
Local session not found.
```

```text
Local sessions are not available.
```